**Deprecation of `inferenceGatewayOidc`**

The Claude Desktop on 3P key `inferenceGatewayOidc`, which defines an external identity provider for gateway sign-in, is deprecated. Its replacement is `inferenceIdpOidc` combined with `inferenceCredentialKind: "external-idp"`. Make the switch once every desktop in the fleet runs a release that reads the new keys. `inferenceIdpOidc` has been available since version 2.7032.0. The original key will keep working, and no end date has been set for it.

```json
"inferenceCredentialKind": "external-idp",
"inferenceIdpOidc": {
  "clientId": "<client-id>",
  "issuer": "<https-issuer-url>"
}
```